**Q: I'm new to following AI in banking. Which areas did Commonwealth Bank of Australia start with when it brought in Claude?**

Fraud prevention and customer service enhancement are the two early priorities. Anthropic's guide "Claude for the financial industry" says Commonwealth Bank of Australia is building its AI transformation on Claude and names those two areas as the early focus of the effort. The bank's Chief Technology Officer, Rodrigo Castillo, pointed to the same pair, describing "fraud prevention & customer service enhancement" as critical areas in which the bank is driving for transformation.